Data held in customer-owned storage on Claude Platform (the Claude API) will not turn up among the Compliance API Activity Feed entries that log views by Anthropic personnel. Anyone reading those `anthropic_access` entries should treat such data as out of their scope, because no record exists for it. This is a stated exclusion of Access Transparency, the feature that produces the entries.